**We'd like Claude Desktop's Microsoft 365 connector to stick with ordinary one-hour tokens. I changed a setting but nothing happened right away. What should I be setting, and when does it kick in?**

Set `continuousAccessEvaluation` to `disabled` on the built-in Microsoft 365 entry of the `managedMcpServers` managed configuration key, the entry with `"server": "microsoft365"`. Claude Desktop began accepting this value in v1.49585.0 (2026-09-08). It has two options: `enabled`, the default, which requests Continuous Access Evaluation-capable Microsoft Graph tokens, and `disabled`, which keeps standard one-hour tokens.

```json
{
  "server": "microsoft365",
  "continuousAccessEvaluation": "disabled"
}
```

A delay is expected, because a change applies only to tokens issued after the connector next starts.